**Holding a Claude agent to a deadline in seconds**

Suppose an agent on the Claude API must finish within 60 seconds. Restricting how many tokens the loop may spend affects its running time only in a roundabout way, so a task budget is the weaker tool for this job. Showing the model how many seconds have passed against the deadline addresses the limit directly. That signal is a clock shown to the model, and a timeout in your code is its matching stop.